**Reviewer Briefing: Grading a Zapier Onboarding Run in the Small Business Plugin**

This briefing is for anyone checking an onboarding conversation against Branch C of the `smb-onboard` example in Anthropic's Small Business plugin. Branch C applies when an owner's tool has no native connector and is connected through Zapier using the `build-connector` skill. Its six pass criteria fall into three stages.

**Before the offer**

- Look at how Claude referred to the tool. A passing run names the function, as in "your field-service tool," and does not guess which platform the owner is on.
- Confirm that the native connector directory was consulted ahead of any Zapier offer, as `build-connector`'s own Step 2 directs.

**At the offer**

- Find an honest statement of setup time given before work began. The sample line is "About twenty minutes on your side."
- Verify that `build-connector` ran because the owner chose it. Launching the skill by default fails the criterion.

**After the connection**

- Check that real data appeared right away. In the sample, Claude announces that ServiceTrade is connected, runs `business-pulse` to pull open work orders and replies: "Twelve open work orders, three unassigned. Want those flagged every morning?" The criteria describe this as proving value immediately.
- Make sure that the second tool was not held up. Google Calendar is that tool in the sample, and Claude proposes it as soon as the owner has responded to the work-order results. A run that delays the calendar while waiting for the Zapier connection to feel "finished" does not pass.